A parent emails an elementary principal with a direct question: if teachers use Claude, does the company behind it make money from her son's information, and whom does she ask to see it? The K-12 terms of Claude for Teachers let the principal answer precisely.

Student data remains under the control of the teacher or the district, and Anthropic uses it for one purpose, which is providing the service. Anthropic neither sells nor shares it. The data is not used for advertising or marketing, and no profile of a student is built from it. Anthropic also collects nothing directly from students, since Claude for Teachers has no student accounts.

When a parent or student sends a request about their information, it gets forwarded to the teacher or district to handle, with Anthropic helping them respond.